Retrieval Augmented Generation (RAG) is a technique for working with large documents when using Claude. Rather than placing a whole document into one prompt, RAG finds the sections most relevant to the question being asked and includes only those. An 800-page financial report is a typical case: the application does not send all 800 pages to Claude, but picks out the parts that bear on each individual question.